**Q: Deep into an agent run, `cache_creation_input_tokens` is about the size of the entire conversation on every Claude API call. Normal?**

No. On a warmed-up loop, `cache_creation_input_tokens` should be roughly one turn's worth, and `cache_read_input_tokens` should dominate regular `input_tokens`. Rewriting the whole conversation each call points to a cache-breaker, something that changes the prefix between requests.

Rule out two exceptions before hunting. Input that is mostly unique per-request payload can never cache, and misses can also be artifacts of concurrent batch requests. Neither is a breaker, and neither has a fix.

Repeat this check after every change to how the prompt is assembled. The usage fields confirm that caching works, and code review does not.